Before the next staff meeting, a school librarian wants some basic footing. Teachers keep saying "AI" in conversation, and she is unsure that everyone means the same thing by it. She has also wondered where an AI's character comes from.

The opening of the Claude Academy course "AI Capabilities and Limitations" has lesson titles that match her questions. Its first section is called "Getting started", and it contains three lessons:

1. "Intro to AI Capabilities and Limitations"
2. "What We Mean by AI"
3. "How AI Gets Its Character"

She can open the course on Claude Academy and take those three in order. They are the first three of the course's 13 lessons. When she wants to go further, the section that follows "Getting started" is Next Token Prediction.